**We're moving from the Messages API to Claude Managed Agents. Where on the agent do I set `display: "updates"` so we keep our status line?**

There's nowhere to set it. A Managed Agents agent has no `thinking` field, and since `display` lives under `thinking`, it has no display setting either. The option that shows progress updates (Claude's short notes between tool calls) exists only on the Messages API, where it's in beta and needs `thinking.display` set to `"updates"` plus the `thinking-display-updates-2026-08-18` beta.

With Managed Agents, follow what the agent is doing through session events. If your interface depends specifically on the progress updates display setting, that part has to stay on the Messages API.